**Developer > Configure Third-Party Inference…** opens the in-app configuration window where Claude Desktop is set up for single sign-on to an LLM gateway. In its **Connection** section, set **Inference provider** to **Gateway** and **Credential kind** to **Interactive sign-in**. In **Gateway base URL**, enter the gateway's address, such as `https://llm-gateway.example.corp`. Leave `/v1` off the end of that address, because the app adds `/v1/messages` itself.